**Layering new guidance on top of an existing system prompt**

An agent's original instructions can stay intact while an application adds more system context during a session. In Claude Managed Agents, currently in beta, the addition is cumulative: the new text joins the session's system context as its own `role: "system"` turn, and nothing is swapped out of the top-level system prompt. A developer expecting to overwrite that prompt mid-session will find it still there. The event that behaves this way is `system.message`, usable on models that support it.